**Active tunnel cap and workspace placement**

The active tunnel cap for MCP tunnels (research preview on Claude Platform) is 10, and it is counted across the whole organization. Ownership of a single tunnel works at a smaller level. Each tunnel is workspace-scoped and belongs to the workspace that the Claude Console sidebar's workspace picker shows when the tunnel is created, so check the picker first.